Parents ask a music school's assistant when the next piano recital is, and it sometimes checks instrument rentals instead. The school's servers expose tools called `lookup`, `find` and `get_info`, each described as "Gets data."

The assistant runs `claude-sonnet-5-6` with the MCP connector (beta), which lets the Messages API call tools on remote Model Context Protocol (MCP) servers. With many tools available, Claude selects among them by their names and descriptions, and three near-identical labels offer little to tell them apart. Clear, specific descriptions improve selection accuracy.

The fix is to rewrite what the servers say about their tools. A tool named `list_recitals` described as "Returns upcoming recital dates and rooms for a given instrument" states what it covers, and the rental tool's description should be equally exact. If the set grows to dozens of tools across several servers, `defer_loading` with the Tool search tool is also worth considering.